# Troubleshooting a LlamaIndex ReAct Agent Notebook That Uses Claude

These checks compare a Python notebook against the Claude Cookbook's "ReAct agent" tutorial from March 2024. A ReAct agent reasons in steps and calls tools between them.

**Async code will not run in the notebook.** Confirm that this cell ran during setup. The tutorial includes it because llama-parse is async-first and notebooks need `nest_asyncio` to run async code.

```python
import nest_asyncio
nest_asyncio.apply()
```

**You are unsure where the Claude API key belongs.** The tutorial sets one environment variable, so check its spelling and that the placeholder has been replaced.

```python
import os
os.environ["ANTHROPIC_API_KEY"] = "YOUR Claude API KEY"
```

**You cannot tell what instructions guide tool selection.** Print the agent's prompts, where `agent` is your `ReActAgent`:

```python
prompt_dict = agent.get_prompts()
for k, v in prompt_dict.items():
    print(f"Prompt: {k}\n\nValue: {v.template}")
```

Look for the key `agent_worker:system_prompt`. Seeing `{tool_desc}` and `{tool_names}` in the output is expected, since these are placeholders in the template.

**You want to know whether the model's output follows the required format.** The system prompt demands that the model always begin with a Thought. It also requires Action Input, the tool's arguments, to be valid JSON with double quotes, and it explicitly rules out the single-quoted style.

**The reply is "Sorry, I cannot answer your query."** That sentence is one of two endings the system prompt prescribes, and it follows "Thought: I cannot answer the question with the provided tools." Review the tools you gave the agent. The other ending is "Thought: I can answer without using any more tools." followed by an Answer.